**Q: I clicked "Export data" in Claude's privacy settings and no file started downloading. Did it fail? I'm new to this and not sure where to look.**

It probably didn't fail. Claude doesn't hand you the file at the moment you click. The export has to be generated first, which can take a short while, and then a download link is sent by email.

Check the inbox of the email address associated with your Claude account, because that is where the message goes. When you follow the link, you must be signed in to your Claude account, or you won't be able to download the data. Act promptly once the email lands, since the link expires 24 hours after creation and may work only once.